# Decision guide: are Claude Managed Agents webhooks enough, or do you also need to reconcile?

Webhooks in Claude Managed Agents (beta on the Claude API and Claude Platform on AWS, beta header `managed-agents-2026-04-01`) notify an HTTPS endpoint when a resource such as a session changes state. Whether they can be your only input depends on what a missed event costs you.

**An event can fail to reach you in three ways:**

1. *Nobody was subscribed.* Delivery goes only to endpoints subscribed to the event's type at the moment of emission. A subscription added afterward receives no backfill.
2. *Every attempt failed.* Anthropic tries each endpoint and event at most three times, waiting a jittered, exponentially growing 5 to 120 seconds between tries. A response that triggers auto-disable gets no retry. Once the final try fails, the event is dropped without being queued, and nothing tells you it was lost.
3. *The endpoint was disabled.* A `3xx` redirect, a URL that resolves to a non-public IP address, or sustained delivery failures set an endpoint to `disabled`. You can fix the cause and re-enable it in the Claude Console, unless you replaced it, but events from the disabled period aren't replayed.

**Webhooks alone suit you** when an event is a convenience, such as a prompt to refresh a view, and an occasional miss is tolerable.

**Add reconciliation** when you must observe every transition. Webhooks aren't a durable log, so list or fetch the resources through the API and compare them with your own records.

**With either choice,** don't infer state from arrival sequence. `session.status_idled` may show up ahead of `session.outcome_evaluation_ended` even when the outcome was produced first, and a resource's `.deleted` event may beat its `.archived` event. Fetch the resource and trust what it says.